Two groups use a board-game design app. Hobbyists want to get in without inventing another password, and game publishers want the app's Claude usage charged to their own company. The developer assumes these are unrelated projects with separate vendors.

Both requests map to features powered by Claude Platform OAuth, which lets people use their Claude account to approve what a product asks for. Signing in with Claude lets the hobbyists sign up for the app and log in with a Claude account. Linked billing lets a publisher pay for the app's Claude usage through its own Claude organization.

The launch plan has to allow for the service's status. Claude Platform OAuth is a Beta Service, meaning prerelease software. Its endpoints, parameters, and behavior can change during the beta, and it might not be suitable for production use.